**Q: After Claude answers in VS Code, gray italic text shows up in the empty prompt box. Did I type that by accident?**

No. That text is a suggested next prompt from the Claude Code VS Code extension. Once Claude has replied, the chat panel can offer a possible follow-up in the empty prompt box, displayed in gray italics. To accept it, press `Tab`, then send the message.

Suggestions aren't free: each one is produced by a short background request, and that request counts toward your plan's usage limits or your API costs. If you don't want them, uncheck the `claudeCode.promptSuggestions` setting, which requires version 2.1.326 or later.